**Q: So Jamf has Claude Cowork approving software vendors automatically now?**

No. Jamf's software vendor review skill in Claude Cowork researches the vendor and drafts answers, but it then walks a reviewer through each answer for approval. The review is a structured set of 12 questions with clear steps. According to Jamf software engineer Nick Benyo, reviews were often late because of the startup cost of manually researching a vendor's capabilities, and the skill now handles that research. Benyo told Anthropic, "The human is still making the decisions. Cowork just makes sure the process doesn’t stall or come back with the wrong data."